A mid-conversation system message, written as `{"role": "system", ...}` and appended to `messages[]` in the Claude API, is treated as an operator-authority instruction and not as user text. This holds on models that support mid-conversation system messages. For models without that support, the fallback is a `<system-reminder>` text block placed in the user turn.